# Annotated request log: a research agent on one streamed message thread

The log below follows an agent that uses message threads on the Claude Messages API (beta header `message-threads-2026-08-12` on each request). The letters A to C stand for response `id` values.

**Request 1, create.** The agent sends full `messages`, `system` and `tools` with `"thread": {"type": "create"}`. The `message_start` event brings id A. The agent records A but waits for `message_stop`, because continuing from A sooner can return a 404.

**Request 2, continue from A.** Only the user's next question is sent. The connection drops before `message_stop`.

**Request 3, the same request again.** Resending the identical continue request is the first step after a dropped stream. Here it succeeds and yields id B. Had it returned `thread_already_continued` or `thread_continue_in_flight`, the agent would have replayed, which means sending its own copy of the whole conversation in a new create request.

**Request 4, resume.** Response B ended in `pause_turn`. The user has typed a follow-up, but no new `user` message may go out while the turn is paused, so the agent queues it and sends:

```json
{
  "thread": {"type": "continue", "previous_message_id": "<id B>"},
  "messages": []
}
```

A 404 at this point would call for a replay that includes paused response B. The request succeeds and yields id C.

**Request 5, create from a summary.** The conversation has grown long, and the agent wants to compact it. An append-only thread offers no way to replace its earlier turns, so the agent's code writes a summary and sends it as an ordinary message in a new create request. That request includes `system` and `tools` again and starts a second thread.